On his first week at a tutoring company, Daniel is unsure which customer-records account he is signed in to, what tools are open to him, and what he is allowed to touch. His company has the AI CRM by MakeBox plugin from the Claude marketplace, and the piece of it that matches his questions is ai-crm-overview. That component is for working with the authorized AI CRM by MakeBox location, and it covers three jobs: it identifies the current account, it finds the CRM tools, and it follows the permissions of the user. Each job lines up with one of Daniel's doubts. The account question is the first job, the tool question is the second, and the work stays within Daniel's own permissions under the third.